**Questions about configuration and confidentiality in `fto-triage`**

The `fto-triage` skill in the `ip-legal` plugin of Anthropic's claude-for-legal repository gives a first look at potentially blocking patents. It is not a freedom-to-operate (FTO) opinion.

*What does the skill read first?* It tells Claude to start with the practice profile at `~/.claude/plugins/config/claude-for-legal/ip-legal/CLAUDE.md`. A `[PLACEHOLDER]` in that file means stopping and pointing the user to `/ip-legal:cold-start-interview`.

*Are matter workspaces on?* For in-house users they are off by default, so practice-level context is used. The setting is under `## Matter workspaces` in the practice profile.

*What happens when they are on but no matter is active?* The user is asked to say `practice-level` or to run:

```
/ip-legal:matter-workspace switch <slug>
```

*Where do a matter's outputs go?* They are written to:

```
~/.claude/plugins/config/claude-for-legal/ip-legal/matters/<matter-slug>/
```

*Can one matter's run see another matter's files?* The skill prohibits this unless `Cross-matter context` is `on`.

*Do FTO matters get special confidentiality?* The skill notes that patent FTO matters are particularly common candidates for clean-team or heightened confidentiality, and it respects the marking recorded in the matter's `matter.md`.

*Why is the output marked privileged for lawyers?* One reason is willfulness. The skill warns that reading the triage amounts to reading about patents, which in some circumstances can count in a willfulness analysis later. Output for non-lawyers is instead framed as research to take to counsel.

*Who can discuss the patents it surfaces?* The skill says not to discuss specific surfaced patents outside privileged channels.